Mei teaches a programming evening class and runs many short experiments in Claude Code, each in a worktree, an independent file tree that keeps parallel sessions from overwriting each other. She starts them like this:

```
claude --worktree feature-auth
```

Worried about leftovers piling up on her laptop, she has put a weekly reminder in her calendar to clear them out by hand.

Claude Code takes care of part of that. When a session exits, a clean worktree is removed automatically. The automatic removal applies to clean worktrees, and it has one exception: if Mei named the session, Claude asks her first instead of removing the worktree without a word. So an unnamed session that leaves its worktree clean needs no tidying from her, and a named session ends with a question for her to answer.